# How to Share Live Results from a Claude Data Dashboard (Beta)

Live sharing is a beta feature of Claude Data that lets people in your organization see a dashboard's results drawn from your own data connections.

**Before you begin.** On Team and Enterprise plans, live sharing has its own organization setting. Owners and Primary Owners find it in Organization settings > Artifacts under **Data**, where certified queries, the other beta feature, also has a setting. These settings are separate from the one for Claude Data itself, which sits under **Templates**. Both betas are on by default on Team plans and off by default on Enterprise plans, so an Enterprise user may need to ask an owner first.

**Steps**

1. Open the dashboard and go through what every chart shows. Live sharing runs on your access to the data source, and anyone you share the dashboard with sees the results whether or not they have access to that source.
2. Open the **Sources** menu on the artifact.
3. Next to each MCP connector, select "Your access." An MCP connector is a connection that links Claude to a data source.
4. If you have not shared the dashboard yet, click "Share." Everything made in Claude Data begins private to its creator, and the "Share" button on the open item is how others receive it.

**What the feature covers.** Live sharing is restricted to the exact queries that the dashboard needs. Those queries cannot be changed unless an editor approves the change. Each chart in Claude Data displays its query, so step 1 can include reading the queries to confirm what each one counts.